# Code review: a Python handler for Claude's Text Editor Tool on Amazon Bedrock

The pull request adds file viewing and editing to an app that calls a Claude 4 model on Amazon Bedrock, using Text Editor Tool version `text_editor_20250728`. Claude requests file operations through this tool, and the app's `text_editor_tool` object performs them.

```python
def run_tool(tool_name, tool_input):
    if tool_name == "str_replace_editor":
        command = tool_input.get("command", "")
        if command == "view":
            path = tool_input.get("path", "")
            return text_editor_tool.view(path)
```

**Blocking: wrong tool name.** `str_replace_editor` is the name used by `text_editor_20250124`, the version for Claude models earlier than Claude 4. That older version is also the one that has an `undo_edit` command. This app needs the following check:

```python
if tool_name == "str_replace_based_edit_tool":
```

**Blocking: missing branches.** Reading `command` and dispatching on it is the right structure. Please add a `str_replace` branch that reads `path`, `old_str` and `new_str` and returns `text_editor_tool.str_replace(path, old_str, new_str)`. The `create` and `insert` commands need branches as well.

**Blocking: chat function untouched.** The diff adds a handler but never enables the tool. Following the Claude Academy course on Claude with Amazon Bedrock, the chat function should take the text editor version string as a parameter and include it in the model configuration.

**Suggested check.** After the fixes, ask Claude to describe the code in `./main.py`. The expected sequence has three parts. Claude sends a tool use request with `{"command": "view", "path": "./main.py"}`, the server returns the file contents as a tool result, and Claude answers in text about the code that it read.